An admin panel loads an agent at version 7, and by the time its user presses save, the agent has reached version 8. Claude Managed Agents can refuse that save with a 409 so the newer change is not overwritten. The refusal happens even if the panel's values are identical to what version 8 holds. Recovery is to fetch the agent again and resend the edit with the fresh number. This protection, the recommended default for updates, comes from supplying `version` (at least 1) on `POST /v1/agents/{id}`.